# Worked example: getting a Python server to start under the Rust MCP client

A developer has compiled the Rust client from the Model Context Protocol (MCP) "Build an MCP client" tutorial and wants it to talk to a script at `./server/weather.py`.

Her first attempt is a bare `cargo run`. The client prints a usage message and exits, because it expects the server's normal start command after `cargo run --`.

She considers this next:

```bash
cargo run -- ./server/weather.py
```

That form is incorrect. The arguments must make up a complete command, and a Python script is not necessarily executable by itself. Interpreted scripts need their runtime named:

```bash
cargo run -- python ./server/weather.py
```

A Node.js server would follow the same pattern, as in `cargo run -- node ./server/build/index.js`, while a compiled server needs only its path, as in `cargo run -- path/to/server-binary`. Had `python` not been found, she would have used its absolute path or checked that it is available in `PATH`. Had the client reported `Unable to list tools from server`, the next step would have been to verify that the server starts successfully and communicates over stdio.

This time the client connects and prints the server's tools, then exits with instructions for setting a key. `ANTHROPIC_API_KEY` was unset, and an empty value would have had the same effect. The `.env` file is optional, since the client falls back to the environment when the file is missing. She can export the key or create a `.env` in the directory where the client runs:

```text
ANTHROPIC_API_KEY=your-api-key-goes-here
```

Once she is chatting, a `[... failed: ...]` line means that the server rejected a call. Claude receives that message as a failed `tool_result` and has the option of retrying with other arguments.